The breakdown-diagnosis skill in Anthropic's Claude for Manufacturing plugin lists these outputs: ranked candidate causes, each with evidence, what to check first, expected fix and repair path; cited prior work orders and close-out notes; a sensor observation summary, given even when the data showed nothing; a figures block; a preventive maintenance (PM) plan adjustment proposal; a downtime record; a bad actor ranking in batch mode; and the maintenance section of the Operations command-center page, produced as an artifact that the user places.